**How `summarize_long_document()` reuses `summarize_document()` (Python)**

`summarize_long_document()` is built on top of `summarize_document()`, the single-pass function that asks Claude to summarize one text against a list of details to extract. In Anthropic's Python example for the Claude API, it calls that function once for each piece returned by `chunk_text()`, a helper that splits the text. Its `model` argument defaults to `"claude-opus-5-6"` (Claude Opus 5.6) and `max_tokens` to 16000. Both values go to every chunk call and to the final combining call.

```python
def summarize_long_document(
    text, details_to_extract, model="claude-opus-5-6", max_tokens=16000
):
    chunk_summaries = [
        summarize_document(
            chunk, details_to_extract, model=model, max_tokens=max_tokens
        )
        for chunk in chunk_text(text)
    ]
    # then one final call combines chunk_summaries
```